On Friday afternoon, a film festival's developer generated a fresh connection credential in the web dashboard and planned to copy it into the cluster on Monday. On Saturday a pod ran out of memory, restarted, and the screening-schedule assistant went dark.

The festival uses a manually provisioned MCP tunnel on Claude Platform (research preview), installed with the Anthropic Helm chart. Pressing **Rotate token** on the tunnel's detail page in the Console kills the current tunnel token at once. From then until the `mcp-tunnel-token` Secret holds the new value and the rollout has finished, a pod that restarts with the old token cannot reconnect, whether the cause is an OOM, an eviction or a node drain.

Update the Secret right after rotating. If availability requirements are stricter, switch to programmatic access (authentication through Workload Identity Federation), where the chart performs the rotation atomically.